Support analysts at a telehealth intake software company use Claude in a staff organization that processes patient records. A developer there wants that organization to get the same safeguards the company offers its customers and believes an existing contract with Anthropic clears the way.

It doesn't. On Claude Platform, accepting the terms for Enterprise Frontier Safeguards (EFS, in beta) gives access only to organizations that don't process protected health information (PHI). Holding a Business Associate Agreement (BAA) with Anthropic makes no difference to that rule. An internal organization, the separate one for staff use of Claude, therefore can't gain EFS by accepting the terms while it processes PHI.

A related setting blocks EFS as well. An organization with HIPAA readiness on can't get EFS, and HIPAA readiness can't be turned off once it's on. The developer must keep it off in any internal organization meant for EFS.